**What number should I pick for the process and thread limit on Claude Code self-hosted runners?**

Derive it from a measurement. Find out how many processes and threads one session needs, multiply by the number of sessions that share the limit, and set the limit higher to leave room. Say a session peaks at 300 processes and threads and four sessions share the limit: together they need 1,200, and a limit of 2,400 accommodates builds that need double.

Setting it too low affects every session under it, because at the limit the kernel refuses new processes and threads, and commands, builds and tests can fail. Claude Code self-hosted environments are in public beta on Team and Enterprise plans.